**Q: What do I actually run to load a local Claude Office manifest onto my machine? Is it a wrapper around `office-addin-dev-settings`?**

It isn't a wrapper. The sideload scripts in Anthropic's claude-for-msft-365-install plugin write files or registry values directly and do not use `office-addin-dev-settings`. Each one takes the path to your manifest, reads the add-in's `<Id>` from it, and installs it the right way for the platform.

On macOS:

```bash
./scripts/sideload-addin.sh ~/path/to/manifest.xml
```

On Windows:

```powershell
.\scripts\sideload-addin.ps1 C:\path\to\manifest.xml
```

Both commands install immediately, so there is no separate step to confirm.